`extra_headers`, like its siblings `extra_query` and `extra_body`, carries a security warning in the Anthropic Ruby SDK. These options under `request_options:` send undocumented or extra parameters to the Claude API, and a value placed in them overrides the documented parameter of the same name. They should therefore be used only with trusted input data.

```ruby
anthropic = Anthropic::Client.new
anthropic.messages.create(
  max_tokens: 1024,
  messages: [{role: "user", content: "Hello, Claude"}],
  model: :"claude-opus-5-6",
  request_options: {extra_headers: {"my-header": "example"}}
)
```